**Timeline: Availability of Claude with Slack**

**October 1, 2025: launch.** Anthropic introduced two ways to combine Claude and Slack. Teams could add Claude directly to a Slack workspace (Claude in Slack), or users could connect Slack to the Claude apps with the Slack connector, so that Claude could search and reference relevant Slack messages in conversation. Each had its own conditions that day:

- Claude in Slack was offered through the Slack Marketplace to teams on paid Slack plans. Workspace administrators had to approve the Claude app before individuals could authenticate with their existing Claude accounts.
- The Slack connector was open to customers on Claude Team and Enterprise plans who had installed Claude in the Slack app. An admin had to enable it for the organization first, after which users could set it up under the "Connectors" tab in their Claude settings.

At launch, Rob Seaman, Chief Product Officer of Slack at Salesforce, said that working with Anthropic to integrate Claude into Slack and Slack context into Claude accelerates a shift he described this way: "Every company is on its way to becoming an agentic enterprise, where AI agents work hand-in-hand with humans."

**January 26, 2026: wider access.** Anthropic announced that the Slack connector was now available for Claude Pro and Max subscribers.

**October 30, 2026: reference date for plan names.** An editor's note on Anthropic's "Claude and Slack" post explains that its mentions of Max from before this date include what are now the Max and Ultra plans.